**Finding out afterwards why a customer is on hold**

*On call, staring at a blocked connection from last week. The original logs are gone. Can I still tell what happened?*

Check `hold_reason` on the stored record. The Python refresh sample for Linked billing (Claude Platform OAuth, beta) puts a connection on hold when its refresh token might have been used, and records one of two reasons. It writes `"lost"` before every send. It changes the value to `"invalid_grant"` when the first response's body contains `"error": "invalid_grant"`:

```python
if error_body(response).get("error") == "invalid_grant":
    save_tokens(connection_id, replace(held, hold_reason="invalid_grant"))
```

An `invalid_grant` on the second request, after a lost first one, leaves `"lost"` in place. Later `refresh_connection()` calls also report the reason: the `RefreshOnHoldError` message includes the connection ID and the stored value, as in `Reason: lost.`